Fatima's data pipeline refactor is a large GitHub pull request, and Claude worked on it for a long stretch before bowing out over cost. Two review threads remain open.

PR Steward, the Claude Code feature that works on pull requests, commented `Claude PR Steward stopped watching this pull request: this session's spend reached the repository's PR Steward budget`. The session on her pull request reached the spend cap that is set for the repository.

She has two ways forward. One is to finish the remaining work herself. The other is to add the `claude-pr-steward-watching` label to the pull request again, which starts a new PR Steward session. With only two threads left, Fatima might handle them directly, and relabel if more failures turn up.